`leave-tracker` is a skill in the Employment Counsel plugin (`employment-legal`), which Anthropic publishes in its GitHub repository anthropics/claude-for-legal. The skill reviews every open employee leave that carries a hard legal deadline. From that set it brings forward only the leaves where the attorney has to make a decision or take an action. Like the plugin's other outputs, what it produces is a draft for attorney review and not a legal conclusion.